**Q: I'm adding a database row for every document my C# service sends to the Claude Files API. What does the upload give back that's worth storing?**

Awaiting `client.Files.Upload` in the Anthropic C# SDK (12.41.0 or later, no beta header) yields a `FileMetadata` object. Two of its properties suit your row:

- `ID` identifies the file. A later message points at the file with this value.
- `ExpiresAt` says when the file expires. It is `null` for a file with no expiry, so make that column nullable.

With the upload result held in a variable named `meta`:

```csharp
Console.WriteLine($"{meta.ID} {meta.ExpiresAt}");
```

Keeping `ExpiresAt` beside the ID is useful because a message that references an expired file fails. The expiry itself is set at upload with `ExpiresInSeconds`.